An online course platform has Claude write feedback on students' lab reports, and that one job dominates its Claude API spend. The developer wonders whether the model could work less hard on each report, or whether a cheaper model would do, and wants a number for the planning sheet.

Those are the effort and model-choice levers, and both are tradeoffs that exchange cost for intelligence. To size their savings ceiling, the most they could save, he takes Anthropic's published tradeoff curves from the Cost Optimization page and applies them to the biggest spend concentrations, here the feedback job. The result goes on the sheet as a range, because the quality cost is unknown until the eval, the project's own quality test, has run. A cheaper model that fails still bills its tokens and then the retry, so a single figure would claim more certainty than he has.